# Migration guide: turning create requests into `ant apply` files

Suppose a script of yours calls the Claude API's create endpoints one after another and passes IDs from one response into the next request. The `ant` CLI command `ant apply` (CLI 1.30.0 or later) can replace it with files.

**Move each request body into a file.** A resource file contains the same body that you would send to that kind's create endpoint. Environments go in `environments/` as YAML, and memory stores go in `memory_stores/` as YAML. Skills differ: a skill is a directory, conventionally under `skills/`, with `SKILL.md` at its root, and it is uploaded as one bundle.

**Keep JSON if you prefer.** Every kind except a skill accepts YAML, JSON, or Markdown. In a Markdown file the frontmatter is the body, and the prose lands in the kind's text field. That field is `system` for an agent, `description` for an environment or memory store, and the first message for a deployment. Vaults have no such field, so a vault Markdown file must contain no prose.

**Replace IDs with paths.** Where the script inserted another resource's ID, write the relative path to that resource's file. In `agents/reviewer.md`:

```markdown
---
name: Code reviewer
model: claude-opus-5-6
skills:
  - ../skills/pr-summary
---

You review pull requests for correctness, security, and readability.
```

The ordering logic in your script is no longer needed, since `ant apply` creates resources in dependency order and substitutes the real IDs.

**Name the schema in YAML files.** A comment on the first line can point to a JSON schema for the kind, as in `memory_stores/review-notes.yaml`:

```yaml
# yaml-language-server: $schema=https://platform.claude.com/schemas/ant/beta/memory_store.json
name: Review notes
description: Recurring issues and house-style decisions the reviewer has recorded between runs.
```